The developer of a smart-home voice assistant wants to switch device controls on and off during a conversation without breaking the prompt cache. Two differently named beta headers seem related, and it is unclear which to send.

Both turn on mid-conversation tool changes in the Messages API, the feature that offers or withdraws tools through `tool_addition` and `tool_removal` blocks in a `role: "system"` message. It is in beta, on the same models that support mid-conversation system messages, claude-haiku-5-5 among them. A request needs one of these headers: `inline-tools-2026-09-15` or `mid-conversation-tool-changes-2026-07-01`.

The choice depends on the platform. Where both are accepted, as on the Claude API, `inline-tools-2026-09-15` is the one to send. With the Python SDK, it goes in the `betas` argument of `client.beta.messages.create`:

```python
betas=["inline-tools-2026-09-15"]
```